**Three deployments, three ruled-out delivery modes**

Consider three participants that want event delivery over the Model Context Protocol (MCP). For a client watching its battery or its costs, polling is a poor choice. For a client behind NAT, webhook callbacks never arrive. For a serverless server, pushing over a long-lived stream is impossible. Because every mode fails someone, the Events extension proposal SEP-3415 (2026-10-05) concludes that none of poll, push and webhook can replace the others, and it defines all three.